**The final step of a RAG pipeline: building the prompt for Claude**

Prompt building is the last step of a retrieval-augmented generation (RAG) pipeline, as taught in the Claude Academy course on Claude with Google Cloud's Vertex AI. The step takes two inputs: the question the user asked and the most relevant text chunk retrieved from the vector database, a specialized database that stores, compares and searches embeddings (lists of numbers that represent text). It combines both inputs into one prompt and gives that prompt to Claude, which then has the retrieved passage available as context for its response.